**Q: Grafana's health check works without a token, right? And how do I see who my token belongs to?**

Yes, `GET /api/health` in the Grafana HTTP API requires no auth. The grafana-api skill in Anthropic's claude-tag-plugins repository shows its response as:

```json
{"database":"ok","version":"..."}
```

Three other endpoints cover identity and configuration. `GET /api/user` returns the current authenticated user, or the service account when that is what authenticated. `GET /api/org` returns the current org for the token. `GET /api/frontend/settings` returns the instance config, including the default datasource and the feature toggles. The health check is the only one of these four that the skill marks as needing no auth.